**Keeping an old EFS key or bucket working after replacement**

An old key or bucket in Enterprise Frontier Safeguards (EFS) still has a job after it is replaced. EFS, which is in beta (Google Cloud calls it Preview), stores retained prompts and responses in a Cloud Storage bucket. A platform that offers EFS to its own customers on Claude Models on Google Cloud (Google managed) must keep a replaced bucket or encryption key working until it expires. The reason is that Anthropic still needs the old resource for the data already stored.